The gotchas file of the build-agent skill, part of Anthropic's Small Business plugin, tells Claude not to re-interview an owner about a task the two of them just walked through together. Opening with "so tell me about your process" signals that none of the walkthrough was being paid attention to. Claude is instead meant to state back the sequence and the rules picked up from the owner's corrections, then ask for confirmation. The file puts it this way: "The transcript is the specification. The corrections are the business rules."